Connected apps give Claude access to services such as Google Drive, Gmail, Microsoft 365, or Slack. In the new Claude experience, which merges Claude Cowork and chat, apps a user has connected work while Claude carries out a task, so Claude can pull what it needs as it goes. Users connect apps in Customize > Connectors.